A target of 500–650 words, spread over seven sections, shapes the sample job post for a made-up Senior Product Manager role. It opens with why the role exists now, gives the company 3–4 sentences, and describes success 12 months in. Next come 5–6 action-verb-led bullets on the work, a list of required versus preferred qualifications, the compensation, and a single sentence on applying. This order comes from `job-post-structure.md`, which the worked example of job-post-builder, a skill in Anthropic's Small Business plugin, follows.